**Guardrail metrics under "until plateau"**

A guardrail metric is any metric an eval records other than the target being optimized; it must not regress outside noise. In the `/claude-api hillclimb` workflow, which iterates on a Claude app against a fixed eval, guardrails double as a stop trigger in the recommended "until plateau" mode. If one regresses by more than noise, the loop halts and reports to the user. This happens even when the target metric is still improving and has not yet flattened out.